**Getting bug reports out of chat threads and into Linear**

Priya manages support for a small scheduling app. Customer problems get discussed in a team channel, and every afternoon she copies the important ones into Linear by hand. Later she returns to the tickets to add progress notes that were already written in the thread.

Claude Tag's Linear connector fits this job. Once Linear is connected, Claude can file tickets and post status updates from a thread in any channel where the connector is on. An admin adds it under **Organization settings > Claude Tag > Claude's connectors**, using a Linear API key made for Claude. Priya can then write in a thread:

```text
@Claude file a Linear ticket for the double-booking bug described above
```

The condition to check first is that the Linear connector is on in the channel where she is asking.